**Q: I came across the SAP Fiori MCP Server plugin while browsing the Claude plugin marketplace. My team mostly works on Fiori apps that already exist, and I assumed a plugin like this only generates new ones. Is that right?**

No, changing applications is part of its stated purpose too. The marketplace listing for the SAP Fiori MCP Server plugin says: "Build and modify SAP Fiori applications with AI assistance." That wording names two activities, building an SAP Fiori application and modifying one, so by the listing's own description the plugin is meant for changes to your apps as well as for creating them. The plugin is an MCP server that brings SAP Fiori development tools to Claude Code.